How much of the retained history is counted when a running async tool call forces you to resend messages from before a summary? On the Claude API, just the call and its most recent result, both of which still reach the model. The rest of the retained messages add nothing to input tokens. This holds only if threshold compaction (beta header `compact-2026-01-12`) actually wrote a summary, that is, when the `compaction` block you pass back after those messages has summary text in it.